A design draft for a knitting-pattern assistant on Claude Fable 5.2 lists a required log column filled from a response header that once explained why Claude's earlier reasoning was dropped. A reviewer asks whether that column can be mandatory.

It cannot. The header is `anthropic-thinking-prefix-mismatch`, a diagnosis for preserved thinking, which binds `thinking` blocks to their conversation. Anthropic has not published it, and it may change or stop without notice. It appears only on some Claude API responses that report a drop or return a 400 in `"error"` mode. It can be missed on streamed responses, and a partner cloud's proxy is not guaranteed to forward it.

The column should be optional: record the header when present and never depend on it. Detection belongs to a diff of consecutive requests, confirmed by `input_transformations` under the `thinking-binding-controls-2026-08-01` beta header.